**Glossary: five Claude Platform identifiers from December 2026**

**`medium`.** The default effort level on Claude Sonnet 5.6, which launched on December 21, 2026, with thinking always on. Claude Sonnet 5.5 defaults to `high`, so a request that omits effort gets a different level after the upgrade. Anyone who depended on the older default should try several levels and name one explicitly.

**`mcp_tool_result`.** The response block in which the MCP connector includes images returned by an MCP tool. Anthropic launched this in beta on December 18, 2026. With the `mcp-client-2026-11-21` beta header, Claude receives those images and the response carries them in this block.

**`read:academy`.** The scope an Enterprise Admin API key needs to read Claude Academy enrollments. On December 21, 2026, the Admin API gained an endpoint that tells Claude Enterprise organizations which members took which courses and who completed them. Organizations with HIPAA readiness enabled can't use it.

**`schema_enforcement_failed`.** A stop reason (the value that says why a response ended) introduced on December 21, 2026. It reports output that didn't match the developer's schema. It occurs rarely, on models later than Claude 5.5, in responses that use structured outputs or strict tool calls. Handle it in code and update the SDK before changing models.

**`"titles"`.** The value of `thinking.display` that selects thinking titles, which are short status lines telling users what Claude is working on while it thinks. They launched in beta on December 21, 2026, on Claude 4 and later models, and they replace the thinking summary. The request has to stream and has to carry the `thinking-display-titles-2026-12-01` beta header.